**Comparison: what two system prompt additions buy and cost on Claude Fable 5.2**

Two optional additions change how much a Claude Fable 5.2 coding agent does on its own. Each raises output tokens, and each leaves the developer with a safeguard to maintain.

The first is a "Finishing work" section. It tells the model to persist while requested work is still owed, to continue with tasks that don't depend on the user's answer, and to diagnose and work through errors, timeouts, locked files, empty results and failing tools by retrying, fixing the request, or using another tool or source. It also says that confirmation on risky or destructive actions still applies.

The second is the ownership sentence:

```text
You are the owner and long-term maintainer of this codebase, and its design is up to you.
```

| | "Finishing work" text | Ownership sentence |
|---|---|---|
| Anthropic's test | Replayed agentic coding sessions at `medium` effort, with a version of the text | Small coding tasks |
| Effect | About half as many sessions ended with unfinished work that could have been continued | Duplicated code was consolidated in about 75 percent of runs, up from under 10 percent |
| Output tokens | Up about 30 percent | Up about 70 to 80 percent |
| Limit or side effect | Endings that list what remains and stop persisted | Changes nobody requested, many of them new tests and documentation |

The safeguards differ. The persistence text removed most endings that ask permission or offer to continue, so the model checks in less, and your application should keep its own confirmation step for risky or irreversible actions. The ownership sentence led Claude Fable 5.2 to change an existing feature's behavior in some runs, and its closing PR summary often omitted small changes. Read the diff along with the summary.